**Code reviewer asked whether my Claude model string is "a snapshot." What should I read?**

*I just typed `claude-opus-5` into the config and moved on. Now I can't answer the comment.*

Three terms come up in Claude's model naming: model IDs, aliases and pinned snapshots. Anthropic explains how each of them works on the "Model IDs and versioning" page, https://platform.claude.com/docs/en/about-claude/models/model-ids-and-versions, and reading it will give you the vocabulary your reviewer is using. As for your string, `claude-opus-5` is the model ID for Claude Opus 5 on the Claude API. The ID is spelled differently on some platforms: Amazon Bedrock uses `anthropic.claude-opus-5`, and Amazon Bedrock (bedrock-runtime) uses `global.anthropic.claude-opus-5`.